The Strand AI connector for Claude, used to predict spatial proteomics from H&E histology slides, separates credit-free actions from those involving credits. Reads, marker discovery, segmentation and dry-run estimates are all credit-free. A real job submission is different: it reserves the credit estimate that was displayed to the researcher.